**`BetaWebFetchToolResultErrorCode`**

`BetaWebFetchToolResultErrorCode` is the result error code type for the web fetch tool in the Claude API beta Messages reference. It is a union of ten string values. Three of them are `invalid_tool_input`, `url_too_long` and `url_not_allowed`, and the type includes seven more beyond those.

```
BetaWebFetchToolResultErrorCode =
  "invalid_tool_input" or "url_too_long" or "url_not_allowed" or 7 more
```